Internal rate of return (IRR) and multiple on invested capital (MOIC) are shown across base, upside and downside scenarios on a 1-page Returns Analysis, next to a sensitivity analysis and the key assumptions driving returns. The page before it, Deal Terms & Structure, also 1 page, handles enterprise value and implied multiples, sources & uses, capital structure/leverage and key legal terms. This is how the ic-memo skill in Anthropic's anthropics/financial-services repository arranges these two parts of an investment committee memo.